Kofi, a hobbyist who builds home-automation scripts on Debian 12, added Anthropic's package source and went straight to installing the Claude desktop app. The terminal answered with `E: Unable to locate package claude-desktop`.

For Claude Desktop on Linux (beta), this message means apt didn't find the repository he had just added. He skipped a step. `apt install` by itself can't see a repository that was added after the most recent `apt update`, so the package lists need refreshing first:

```bash
sudo apt update
sudo apt install claude-desktop
```

The order matters: add the repository, run `sudo apt update`, then install. If the error persists after the refresh, the repository entry, the machine's architecture and any errors about `downloads.claude.ai` are the next things to check.